During a cleanup, team lead Amara finds a container of agent memories on Amazon Bedrock that nobody on her support-tooling team recognizes. She wants to learn who or what set it up before deciding what to do with it.

The `anthropic_beta_bedrock_memory_store` data source in the Anthropic Terraform provider retrieves a memory store, a named container for agent memories, and its read-only `created_by` attribute identifies the caller that created the store. The nested attributes of `created_by` are `iam_user_actor`, `person_actor`, `role_actor` and `root_user_actor`.

```hcl
data "anthropic_beta_bedrock_memory_store" "unknown" {
  memory_store_id = "memstore_..."
}

output "creator" {
  value = data.anthropic_beta_bedrock_memory_store.unknown.created_by
}
```

Amara may not get an answer this way. `created_by` is null when no creator was recorded, so her configuration should allow for that before it reads any nested attribute.